**Q: I assumed the `f` key in Claude Code's `/usage` handles every text-style suggestion, like trimming my CLAUDE.md. Is that right?**

Only some of them. Take a recommendation row like `25%  Trim ~/code/api/CLAUDE.md · 49k tokens per request`. Its ending is neither an `/effort` command nor `run` plus a command. For rows of that shape, pressing `f` (Claude Code v2.1.305 or later) adds a step to the prompt Claude receives in some cases, and in the other cases does nothing.

Watch what Claude proposes, since that prompt asks it to show each change first. When no change appears for a given row, the recommendation is yours to carry out by hand. Recommendations appear on Pro, Max, Ultra, Team, and Enterprise plans.